Someone who wants Claude to have both the right information and a fixed way of acting on it does not need to pick one feature over the other. In the Claude apps, the information belongs in a project, where uploaded files form a knowledge base, and the process belongs in a Skill, a package that teaches Claude to complete a task repeatably. This division between what Claude knows and how Claude proceeds is the reason Projects and Skills work as a pair.